# Decision guide: which limit stopped Claude Tag?

Claude Tag, Claude in Slack, posts different messages for different limits. Match the wording to find the cause and the fix.

| Message | Cause | What to do |
|---|---|---|
| "You've reached a Claude Tag spend limit." | Usage hit a spend limit an admin set for the whole organization or for this channel. The wording is identical for both. | Ask your admin to raise it at `claude.ai/admin-settings/usage/claude-tag`. |
| "You've reached your individual extra usage limit, so I couldn't finish this turn." | You're in a one-to-one DM, where usage is billed to your seat, and your own extra usage limit is the cap. | Ask a claude.ai organization owner to raise it in the claude.ai admin settings under **Usage**, or wait for the reset when the next usage period starts. |
| "Your organization has reached its extra usage spend limit, so I couldn't finish this turn." | In a DM or a channel, the cap is the organization's extra usage limit rather than a Claude Tag spend limit. | Same choice: an organization owner raises it under **Usage**, or it resets with the next usage period. |
| "That message didn't get through to Claude." or one beginning "Rate-limited delivering that message" | A rate limit. Requests came in faster than Claude accepts them at that moment. | Wait a few seconds and resend. |

Two mistakes are worth avoiding. A rate limit resembles a spending cap, but a higher spend limit does nothing for it. And the admin who raises a Claude Tag spend limit is the person who manages the organization's Claude account at claude.ai, not necessarily the Slack administrator.